The clinical-trial-protocol-skill in the anthropics/life-sciences repository requires an MCP server for protocol research, and no fallback is available. An unavailable server is detected in Step 1, the step that researches similar protocols. In that case the skill displays an error together with installation instructions and allows the user to retry after installing the MCP server.